**Q: If I turn on streaming with Claude on Vertex AI, my server has to keep sending new requests to fetch each next piece of text, right? That sounds like a lot of calls.**

No, a streamed response is still a single request to Claude. Once streaming is enabled, Claude immediately sends back an initial response indicating that it has received your request and is starting to generate text. A series of events follows, each containing a small piece of the overall response. All of those events belong to the one request you made, so your server never asks separately for the next piece. It reads the events as they arrive and can forward the text chunks to your client application right away.